**Q: What has to change before the Chat SDK × Claude Managed Agents quickstart goes beyond localhost?**

Two things, according to the quickstart's `skill.md` in anthropics/claude-quickstarts. First, replace the demo `getUser` in `src/bot.ts`, which treats every visitor as the same `local` user, with your real session lookup, such as NextAuth, Clerk or a session cookie. Second, scope the session routes to the user that lookup resolves. One suggested way is to write the user ID into the Managed Agents session's `metadata` when the session is created, then filter on it in `listSessions` and in `ownedSession`, the gate in `src/managed-agents.ts` that every session-touching route goes through.